A game studio built an asset-pipeline agent on Claude Sonnet 5.5. Its harness, the code that executes the model's tool calls, looks up tools by exact name and throws an exception on any mismatch. Once in a while a long job dies with an unknown-tool error, even though the tool was declared.

The logs explain it: the model called `bash`, and the tool is declared as `Bash`. Claude Sonnet 5.5 occasionally uses a name that differs from the declared one only in letter case. It can also pass a known parameter under a slightly different name.

Such a call shouldn't be a fatal error. The studio's harness can accept it when the match is unambiguous. Alternatively, it can return a `tool_result` with `is_error: true` that states the exact expected name, and the model usually fixes the call on its next turn.